**I build Vaadin apps and saw a Vaadin entry in the Claude plugin marketplace. What can it actually look up for me?**

The Vaadin plugin in the Claude plugin marketplace is meant for building Vaadin applications, and its listing names three kinds of reference help. It looks up current Vaadin documentation, it looks up the Java API, and it searches Vaadin Directory for add-ons. So a question about what the docs currently say, a question about the Java API and a hunt for an add-on each match one of the listed capabilities. These lookups sit alongside the plugin's skills, which cover tasks such as project setup and form layouts.